**Q: We've shipped a few SDK integrations before. What does the Zoom plugin's runbook flag about event and state handling in React Native Meeting SDK apps?**

Three practices appear under that step of the preflight runbook in the partner-built Zoom plugin for Claude. When meeting or session state changes, correlate the change with the participant's identity and role. Reconnect transitions and waiting-room transitions should be handled explicitly in your code. Finally, callback, promise and event handlers should be idempotent, meaning that running one more than once has the same effect as running it once. The runbook's reason for that last point is to avoid duplicate actions.